YAML, JSON, and Markdown are the three formats `ant apply` (`ant` CLI 1.30.0 or later) accepts for a Claude API resource file, with skills as the exception. In Markdown, the frontmatter is the request body, and the prose fills the text field of that kind:

- Agent: `system`
- Environment or memory store: `description`
- Deployment: the first message

Vaults have no such field, so a vault's Markdown file must contain no prose.